**Q: Can Claude Code work through our AWS account instead of a direct Anthropic login? If so, how do I set it up?**

Yes. Claude Code can run through Amazon Bedrock, and there are two ways to configure the Claude Code CLI and the IDE extensions for it. The first is the login wizard, which walks you through credentials, region and model choices interactively. The second is manual setup, where you configure Amazon Bedrock through environment variables yourself, for example in CI or a scripted enterprise rollout.

Both routes need the AWS-side work first, including a use case form submitted once per AWS account. The Code tab of the Claude Desktop app is a separate case: there, you or your administrator configures the app itself for Amazon Bedrock.